**Isn't `bedrock-mantle:CreateInference` enough when I use a token?**

*My IAM identity has that permission already. I figured a bearer token generated from it would be ready to call Claude.*

You need a second permission. To call Claude in Amazon Bedrock with a bearer token (an Amazon Bedrock API key), the IAM identity behind the token must hold both of these:

```
bedrock-mantle:CallWithBearerToken
bedrock-mantle:CreateInference
```

The rule covers both token types. Which identity to check depends on the type: a short-term token carries the permissions of the IAM identity that generated it, while a long-term token carries those of the IAM user it belongs to.